A new workspace is the required starting point for an organization that has Legacy ZDR (Zero Data Retention) on Claude Platform on AWS or on Claude Models on Google Cloud (Anthropic managed) and wants Anthropic's beta ZDR offering. The option to pick during workspace creation is **Enterprise Frontier Safeguards**, or EFS. On Claude Platform, EFS is switched on for individual workspaces rather than for the entire organization, so enabling it in one changes nothing in the others, Legacy ZDR workspaces included.